After a refactor, a used-car comparison agent on `claude-sonnet-5-6` replays its stored history, which ends on a server tool result, and the Claude API answers with a 400. The refactor dropped the token that the previous response had returned.

With Resumable Messages enabled (beta, header `resumption-2026-10-08`), that token is what continues an unfinished turn. A tokenless request receives the code `resumption_token_required` in `error.details.error_code` when `messages` ends in any of these:

- a server tool call
- a server tool result
- an incomplete `thinking` block

The same code appears on a message thread when a continue request from a paused response has no token and `messages` is empty.

Restoring the token fixes the request. If the token is gone, continue without it: resend an earlier resuming request with its unexpired token, start the turn again, or prepare the turn and send a `user` message.